Over 125 million academic papers make up the corpus that one Claude marketplace plugin says it opens to users. That number comes from the listing for Elicit, a plugin for searching and analyzing scientific papers that can be added to Claude. The listing states the figure as "over 125 million," so it gives a lower bound and no exact count.